**Write tools in Claude's Microsoft 365 connector: when they don't appear**

Write tools let Claude send email, manage calendar events, create and update files, and send Teams messages on a member's behalf. If a member doesn't see them, an admin takes three steps:

1. Confirm that a Microsoft Entra administrator consented to the updated permission set that includes write scopes.
2. Confirm that write tools are enabled in the connector configuration, or that a role-based access policy grants them to the member.
3. Have the member disconnect and reconnect Microsoft 365 in Customize > Connectors.